**I never wrote an API version anywhere in my app, yet I'm told I'm on `2023-06-01`. Who picked it?** I use one of Anthropic's SDKs to call Claude and want `2026-10-21`.

**Answer:** The SDK did. Each major version of an Anthropic SDK sends whichever Claude API version was current on that major version's release, so your dependency choice is also your API version choice. To get `2026-10-21`, install the first release for your language that uses it, such as 2.0.0 of the Python `anthropic` package or 1.0.0 of TypeScript's `@anthropic-ai/sdk`.

One group of calls is exempt. Amazon Bedrock offers `2026-10-21` only for Claude 4.7 and later models, so code calling a model numbered 4.6 or lower there should remain on the SDK version it runs today.